**Q: Our ML team has shipped plenty of classifiers. Users of our app on Anthropic's API can upload images and message each other. Should we build child safety detection in-house or buy it?**

Either route is open. When a deployment lets users upload or generate images or videos, or interact with other users, you can implement detection on your own infrastructure. Organizations may choose to build custom classifiers tailored to their threat model. For many, though, a vendor or partner solution may be the more practical path, and several providers offer hash-matching or image, video or text classifier solutions. Anthropic does not mandate a particular vendor. The Tech Coalition's Pathways program can help companies evaluate and access detection options suited to their platform.